# Briefing: The 25 Required Charts by Report Group

Anthropic's initiating-coverage skill, found in the equity-research plugin of the financial-services GitHub repository, assigns its required Task 4 charts to six groups. Chart numbers do not run consecutively within every group, so the assignments are set out here.

**Investment Summary.** The one chart is chart_01, Stock Price Performance, a line chart comparing the stock price with a market index across 12-24 months. The final report uses it on page 1.

**Financial Performance.** Revenue by product (chart_03) and revenue by geography (chart_04) are joined by five others: chart_02 Revenue Growth Trajectory, chart_10 Gross Margin Evolution, chart_11 EBITDA Margin Progression, chart_12 Free Cash Flow Trend and chart_14 Scenario Comparison (Bull/Base/Bear).

**Company 101.** Seven charts describe the company and its market. Five are numbered in sequence: chart_05 Company Overview/Timeline, chart_06 Key Milestones Timeline, chart_07 Organizational Structure, chart_08 Product Portfolio Overview and chart_09 Customer Segmentation. The other two are chart_15 Market Size Evolution (TAM) and chart_16 Competitive Positioning Matrix.

**Competitive & Market.** This group pairs chart_17 Market Share Breakdown with chart_18 Competitive Benchmarking.

**Scenario Analysis.** Its only entry is chart_13, the Operating Metrics Dashboard. The Bull/Base/Bear comparison is listed under Financial Performance instead.

**Valuation.** Besides the DCF (discounted cash flow) sensitivity heatmap in chart_28 and the football field of valuation ranges in chart_32, the group lists chart_29 DCF Valuation Waterfall, chart_30 Trading Comps Scatter Plot, chart_31 Peer Multiples Comparison, chart_33 Price Target Scenarios and chart_34 Historical Valuation Multiples.

The groups contribute 1, 7, 7, 2, 1 and 7 charts, which sum to 25.